"Changes" and "Causes measured and decided" are the two destinations for a cause of broken thinking in a Claude API preserved-thinking migration report. A cause here is an edit to earlier content that invalidates `thinking` blocks on a model like Claude Opus 5.5. Under "Changes" it becomes a numbered diff. Under "Causes measured and decided" go the shapes with no append-only form, meaning they have no natural rewrite that only adds content; each entry states what was measured, what keeping the edit costs and which setting was chosen.